**About to `git add` the eval cases for our Claude app. They came from live traffic and the owner agreed they're representative. Anything left?**

One confirmation remains. When an eval's inputs were sourced from production data, approving them also means the app's owner confirms they're comfortable with this exact set living in the repository. Agreeing that the cases are representative answers a different question, and so does an earlier agreement to pull a sample. Ask during the input review, while the specific cases are in front of them. If the answer is no, you can store only identifiers in the repo and have the runner fetch the real inputs at eval time.